**Our database stores each Chinese product name twice, once in characters and once in pinyin. Which version goes to Claude?**

Send the characters. For optimal results with Claude, submit text in its native script rather than in transliteration, which is text respelled in another writing system, as pinyin does with Latin letters. Claude processes input and generates output in most world languages that use standard Unicode characters, so the original text can go directly into the `content` of a Messages API user message. The same recommendation covers other languages, for example Korean in Hangul or Bengali in Bengali script. It also helps to state in the prompt which language the input is in and which language you want back, as this improves reliability.